**Why telemetry export configured in a project has no effect in Claude Code**

A team commits variables for exporting telemetry to its shared project settings, or a developer adds them to the project local file, and Claude Code disregards them. The limit comes from where they were written: those two files cannot set such variables, with only a handful of off values getting through. The restriction concerns telemetry export variables inside the `env` key of project and local settings.